A team whose Claude API agent sends one big, unchanging set of tool schemas with every call is paying for identical tokens again and again. If the bill is the concern, the team can cache those schemas a single time and let thousands of requests draw on the cached prefix at a lower cost. The feature that does this is prompt caching. One limit should be clear before relying on it: the number of tokens occupying Claude's context window stays exactly the same, and only the cost on later requests goes down.